**Q: What does the first step of the Clinical Trial Protocol skill in anthropics/healthcare do?**

It gathers evidence. Step 1 of the Clinical Trial Protocol skill, a Claude Code skill in Anthropic's GitHub repository anthropics/healthcare, is titled "Research Similar Clinical Protocols and Evidence". Its instructions live in the skill's file `references/01-research-protocols.md`. The stated purpose is to research three kinds of material: similar clinical trials, FDA guidance documents and published protocols. What Claude finds there is meant to inform the development of the clinical protocol. The skill as a whole generates preliminary protocols for medical devices or drugs, and its README warns that these do not constitute official FDA or IRB determination or approval.